The update log of the thesis-tracker skill, part of Anthropic's anthropics/financial-services repository, holds one entry per new data point or development. Each entry has five fields. Date says when it happened. Data point says what changed, such as an earnings beat, a management departure or a competitor move. Thesis impact states whether the change strengthens, weakens or neutralizes a specific pillar, a pillar being one of the thesis's supporting arguments. Action is No change, Increase position, Trim or Exit. Updated conviction is High, Medium or Low.